Amara, a data engineer, runs Claude Code with `CLAUDE_CODE_USE_VERTEX` set. She chose the speedier response option, yet answers arrive at the usual pace, and a colleague on an older model can't get Claude to look anything up online.

Her provider is Google Cloud (Google managed), part of Google Cloud's Agent Platform, where both features have partial support. Fast mode works with Opus 5.6 and Fable 5.2 in the global region and in the US and EU multi-regions. If Agent Platform refuses fast mode, Claude Code runs at standard speed, which matches what she sees. She should confirm that her model is Opus 5.6 or Fable 5.2 and that her region is one of those three.

Web search on Google Cloud (Google managed) is available for Opus 4, Sonnet 4, Haiku 4.5, and later models. Her colleague needs to switch to one of them.